Coaches at a youth soccer league chat with a Claude-based assistant. One types, "The attendance spreadsheet shows a dip in March, so what might explain it?" The assistant launches into its workbook-building routine, though the coach only wanted to talk through the numbers.

That routine is an Agent Skill, and it has failed the triggering accuracy check, which asks whether a Skill activates for the right queries and stays inactive for unrelated ones. Firing on every mention of a spreadsheet, even when the user just wants to discuss data, is a standard example of this failure. When trigger accuracy declines, the remedy is to update the Skill's description or instructions. The league's developer can reword the description around creating and editing workbooks, then add the coach's message to the evaluation suite as a should-not-trigger case.